Backward progression, forward progression, misconceptions and learning components all depend on nothing more than a math standard's `caseIdentifierUUID`, the identifier obtained when the standard is resolved in the Learning Commons Knowledge Graph. Since none of these four lookups waits on another, they can go out together once that identifier is in hand. The `k12-lesson-differentiation` skill (anthropics/k12-teacher-skills) therefore instructs Claude to issue them as a single parallel batch. Looking up Illustrative Mathematics lesson materials stays separate and runs on its own terms, untouched by the batch.